Claude in Chrome brings Claude into the user's browser. Anthropic's article of November 20, 2025, on new features in the Claude apps gave it three jobs: handling forms, extracting data and automating repetitive steps. It was presented as one of the ways Claude meets users where they work, alongside Claude on mobile and connections to outside tools.